`archiveToS3(file, meetingUuid)`, from the Recording & Transcription guide of the partner-built Zoom plugin for Claude, streams a recording directly from Zoom to Amazon S3. It requests `file.download_url` through axios with a Bearer token and `responseType: 'stream'`. The resulting stream, `response.data`, goes to the guide's `uploadToS3` helper, which uses it as the upload's `Body`.

```javascript
const response = await axios({
  method: 'GET',
  url: file.download_url,
  headers: { 'Authorization': `Bearer ${accessToken}` },
  responseType: 'stream'
});
```